A forum operator has a small job that labels new posts as spam or not spam. It was copied from an old tutorial and uses `claude-3-haiku-20240307` on the Claude API. The job's log shows nothing but failed requests since late April 2026, and spam has piled up.

The timing matches the retirement of Claude Haiku 3. Anthropic deprecated the model on February 19, 2026 and retired it on April 20, 2026. Retired means the model can no longer be used, and the Messages API on the Claude API returns a 404 `not_found_error` for it.

Anthropic's recommended replacement for Claude Haiku 3 is `claude-haiku-4-5-20251001`. The operator swaps that ID into the job and checks its labels against a sample of posts that moderators have already sorted.